`claude-<family>-<version>` is the shape shared by the aliases, or recommended Claude API model IDs, of all current Claude models. Aliases are lowercase, and a hyphen stands where the version has a dot, which makes Claude Sonnet 5.5 `claude-sonnet-5-5`. Four models with no minor number end in a bare `-5`: `claude-fable-5`, `claude-mythos-5`, `claude-opus-5` and `claude-sonnet-5`. The shape helps in reading listed IDs, but inventing new IDs from it causes API errors when they are incorrect.